Publishing a skill to the organization is an option on Claude Team and Enterprise plans, offered as an alternative to sharing the skill with specific people. A skill is a saved set of instructions for one task, such as an HR team's `/first-week-plan`. Publishing depends on two things: skill sharing must not be off for the organization, and the organization's admin must allow publishing.